Linking a developer handoff to its implementation ticket, and creating sub-tasks for each section of the spec, are steps Claude is told to take when a project tracker is connected. A connected design tool brings different instructions: take exact measurements, tokens and component specs from Figma, export assets, and produce a complete spec sheet. Both conditions appear under "If Connectors Available" in the `design-handoff` skill of Anthropic's design plugin, in the anthropics/knowledge-work-plugins repository on GitHub.